A small team behind a comic-book lettering service is building an internal control panel for agents that run on its servers. The first sketch has buttons for "see backlog," "end job," "grab job" and "keep job alive," each needing an HTTP call.

Half of that sketch can go. With self-hosted Claude Managed Agents (beta), the worker helpers run the claim and keep-alive loop, so you don't call those endpoints directly. Monitoring or operations tooling needs these two:

```
GET /v1/environments/{environment_id}/work/stats
POST /v1/environments/{environment_id}/work/{work_id}/stop
```

The first returns the queue state for an environment. The second asks the worker handling a specific session to shut it down, with `work_id` naming the work item. The panel should authenticate with the organization API key and run outside the worker host, since `ANTHROPIC_API_KEY` on that host is exposed to agent tool calls.